**Who adds the `anthropic-beta` header on the command line?**

Agents, sessions, deployments and environments are among the Claude API resources in beta, and a request for one of them from the `ant` CLI carries the matching `anthropic-beta` header without the developer typing it. The CLI attaches it to every command in the `beta:` namespace, choosing the header appropriate to that resource.

```bash
ant beta:sessions:events list --session-id session_01...
```

When the default is not the one wanted, such as when opting into another schema version, the flag that overrides it is `--beta <header>`.